A penetration tester hands developers a stack of model-found bugs, each with a working demonstration, and many come back rejected. She can't see how a bug that reproduces can be called a false alarm.

Anthropic's "Using LLMs to secure source code", a May 27, 2026 guide to working with Claude Opus, reports a similar case. One team scanning a large project had a 40% false positive rate and dug into why. The findings were reproducible, and the PoCs (proofs of concept) proved exploitability. The dev team who owned the code still dismissed them as false positives, because the bugs didn't fit the project's threat model, its definition of what counts as a vulnerability.

Another team's CISO (chief information security officer) summed it up: "[The model has] good context of the code, but not good context of us." The guide puts threat modeling first, before any scanning starts.